Dana, a security administrator at a diagnostics lab, has one week to get staff computers ready for local Cowork sessions in Claude Desktop. She isn't an Owner of the lab's Claude Enterprise organization, and the person who is will be traveling for most of that week.

Three tasks in the Cowork (local mode) setup for the HIPAA configuration need an Owner, and they should be arranged early. The first is getting the organization ID, which goes into the Claude Desktop policy, the settings that a device management tool installs on each computer. The second is the network setting for Cowork, which limits network access for Cowork shell commands. The third comes after the Primary Owner applies the HIPAA configuration: checking that Cowork is on, because applying the configuration can turn it off.

Dana can send all three requests now and book the Owner's time for the final check.